The ELA (English language arts) reference of Anthropic's `k12-lesson-differentiation` skill treats decoding and reading fluency as "hard prerequisites for comprehension work". In its view, comprehension scaffolds cannot compensate for gaps in these foundations, and a student who cannot decode the text fluently cannot be scaffolded into understanding it. The same file identifies what it considers the most common failure mode in K–5 below-level differentiation: giving comprehension scaffolds to a student whose root problem is foundational.